Four folders begin with `review-`, and a support engineer at a translation-agency portal told a customer they all have the same access. The customer, who holds its own bucket, asked for that in writing, and the claim needs correcting.

The review role in the Enterprise Frontier Safeguards (EFS) Terraform setup file for Amazon S3 on Claude Platform handles them in three ways:

| Prefix | Write | Read | List |
|---|---|---|---|
| `review-cases/*` | yes | yes | yes |
| `review-responses/*` | no | yes | yes |
| `review-summaries/*` | new objects only | no | no |
| `review-notices/*` | new objects only | no | no |

The role has no `s3:GetObject` on summaries or notices. Every statement behind this table also excludes sessions whose source identity, the purpose name set when assuming the role, is `anthropic-efs-review-removal`. The published file is for review; the customer runs only the one from the **Connect storage** dialog box.